**Target 70%, land about 20 percent under**

Claude Opus 5.6 can overshoot a word or character maximum slightly. Telling it to aim for about 70% of the maximum offsets its habit of writing longer than it estimates. With Anthropic's sample text, testing showed almost every reply fitting, most of them roughly 20 percent below the cap. Safety information is the exception, since the model may go over to include it. This instruction opens the sample word-limit system prompt, which should be added only when the limit is strict.